An e-learning company's proxy collects each model reply in full, logs its size, and only then hands it on. That design never troubled a quiz tool with two-line answers. Now a course-authoring agent on a self-hosted Claude Managed Agents server will write whole modules through the same proxy, and the developer wonders whether holding replies back is safe.

It is not. A model gateway, meaning a service you run that receives the server's model calls, must pass on streamed replies as they arrive. If it waits, long replies can fail, and a full course module is a long reply.

The fix belongs in the gateway: change it to relay the stream as it comes in rather than holding it until the end. Make that change before restarting the Claude Managed Agents servers to send calls through the gateway.